The shipping cutoff at an online plant shop has moved, and the support agent's saved note still gives the old time. The developer's habit is to delete the note and add it again under the same file name.

On Claude Managed Agents, the note is a memory: one text file in a memory store, which persists across sessions (public beta). The call for changing a memory that already exists is `memories.update`, while `memories.create` is for a new path. The two are addressed differently: `create` works by path, and `update` takes the `mem_...` ID. An update can change the `content`, the `path`, or both.

This Python SDK call changes both:

```python
client.beta.memory_stores.memories.update(
    mem.id,
    memory_store_id=store.id,
    path="/policies/shipping.md",
    content="Orders placed before 2 pm ship the same day.",
)
```

Passing only `content` is enough when the file should stay where it is.